The second and later runs of a Claude Academy import (Admin API; Claude Enterprise, HIPAA readiness not enabled) start from the newest change time you have seen on any member's course record. That time is `updated_at`: `updatedAt` in PHP, `updatedAt()` in Java, `UpdatedAt` in Go and C#. The Python SDK takes it in the `updated_at_gte` filter:

```python
last_updated_at = "2026-10-08T18:04:10.250000Z"

enrollments = client.organization.academy.enrollments.list(
    updated_at_gte=last_updated_at,
    order_by="updated_at",
    order="asc",
    limit=1000,
)
```

Expect possible repeats of unchanged records and no notice of removed ones. Rejoined members, changed email addresses and changed course titles might not surface.